Refreshing tokens by hand is not part of using an OAuth-protected Model Context Protocol (MCP) server in Claude Code. You open `/mcp` at the prompt and follow the login steps in the browser, and from there renewal is automatic and storage is secure. What Claude Code keeps and renews for that server are its OAuth authentication tokens.